Applying a historical price to one transaction in TRES Finance should not overwrite the prices on other transactions. A one-day window addresses this: the start and end dates both equal the transaction's date, and the unit price is the one found in the historical lookup. The tres-cost-basis skill in the TRES Finance plugin for Claude Code gives Claude this instruction for `bulkFiatEdit`, the mutation that overrides fiat prices across a date range. An excerpt of the variables for a price of $0.015 on 2018-06-18:

```json
{
  "startDate": "2018-06-18",
  "endDate": "2018-06-18",
  "unitPrice": 0.015
}
```